**We import from `anthropic._types`. Safe on 1.x?**

*A former teammate wrote the line below for some type hints. Does it survive upgrading the `anthropic` Python SDK from 0.x?*

```python
from anthropic._types import AsyncTransport, ProxiesDict
```

Don't count on it. Both names on that line, `AsyncTransport` and `ProxiesDict`, are among the exports that 1.x renamed or removed, so the import belongs on your list of things to fix. `anthropic._types` is a private module, and imports from it need checking in this upgrade just as imports from the top-level package do.

Find them with `rg -n -F 'anthropic._types'`, then search for the two names themselves to locate the annotations that use them. The source of the import decides whether a match counts: here it is `anthropic._types`.